A biotech patent attorney comes out of an inventor meeting with scrawled interview notes and a recording of the call. The invention involves chemical structures and gene sequences, and she dreads retyping everything into a clean format before drafting can begin.

Solve Intelligence is built so that she can skip that step. According to Anthropic's case study, writing an application in the product starts from whatever the attorney already has, such as interview notes or a recording of a client call. Claude, working inside Solve Intelligence's chat assistant, takes in that material whole and builds the application together with the attorney. It uses specialized tools for figures, chemical structures and sequence listings, so attorneys begin from what they hold rather than reformatting it first.